`user.tool_confirmation` in Claude Managed Agents answers one tool call at a time, identified by its `tool_use_id`. When multiple tools are pending, the client responds once per tool-use event that has `evaluated_permission === 'ask'`. Three such events, for example, call for three confirmations, each carrying the `id` of its own event and its own `'allow'` or `'deny'` result.